**Compliance API availability**

The Compliance API, Claude's record of activity feed events, chat data and file content, is generally available to two groups. The first is organizations using Claude chat on Enterprise plans, with one exclusion: Public Sector organizations are not included in that general availability. The second group is Claude Platform customers.